**Auto-approval or confirmation for a Bedrock agent's tool calls**

Whether a tool call needs confirmation or is approved automatically can be decided separately for each of several tools on a Managed Agents agent on Amazon Bedrock. With the Anthropic Terraform provider, `bash`, `edit` and `glob` can each have their own choice. The setting is the optional `permission_policy`, placed in the tool's block under `tools.agent_toolset_20260401.configs` on the `anthropic_beta_bedrock_agent` resource. Here `glob` and `edit` get different policies:

```terraform
tools = [{
  agent_toolset_20260401 = {
    configs = [
      { glob = { permission_policy = { always_allow = {} } } },
      { edit = { permission_policy = { always_ask = {} } } }
    ]
  }
}]
```